A computational biologist heard at a seminar that Harvard has a collection of AI tools aimed at scientific discovery, and he wonders whether it can be added to his existing research setup.

It can, as an optional part of the bio-research plugin that Anthropic publishes in the GitHub repository anthropics/knowledge-work-plugins. The plugin's `start` skill lists a tool database from Harvard MIMS, shown by the placeholder `~~tool database`, that provides AI tools for scientific discovery. It is an MCP server, the kind of component that supplies the plugin's data sources and tools.

This server is installed separately and requires a binary download. He installs it by downloading `tooluniverse.mcpb` from https://github.com/mims-harvard/ToolUniverse/releases. It is one of two optional servers that the skill tells Claude to mention, the other being a genomics platform.